**We're rethinking how our app's information is organized. Does the user-research skill in Anthropic's Design plugin name a method for that kind of decision, and is it a big undertaking?**

It does: card sorting. The user-research skill in the Design plugin, from Anthropic's knowledge-work-plugins repository, lists card sorting as best for information architecture decisions, which are decisions about how information is structured. The suggested sample is 15-30 participants and the time is 1 week. Among the six methods in the skill, card sorting is the only one whose time is a single figure, and none is listed as shorter than that week. It needs more people than usability testing or user interviews, which each call for 5-8, and far fewer than surveys, which call for 100+.